**`fetch-reference.js`: the `cms-catalog` kind and `ingest:` entries**

`fetch-reference.js` loads reference data into DuckDB for the fraud-detection skill in Anthropic's anthropics/healthcare repository. For kind `cms-catalog`, a data.cms.gov DCAT entry with a clean CSV, it resolves the URL from data.json, downloads with curl, builds the table with `ingestCsv()` (which has an iconv fallback) and deletes the temporary CSV. For kinds `csv`, `zip` or `mcd-coverage` with `ingest:`, it calls `ingestLocalCsv()`, keeps the raw files and runs:

```
CREATE TABLE AS SELECT * FROM read_csv(glob, …opts)
```